Halfway through each run, a chart-making agent for a sports-statistics site installs a plotting library. The developer reaches for the switch that lets installs work: `allow_package_managers` (Java, PHP: `allowPackageManagers`; C#, Go: `AllowPackageManagers`), a setting of a `limited` cloud environment in Claude Managed Agents (beta).

That switch is broad. It opens the package manager hosts to sandbox code, and they include every repository and path on `github.com`, `gitlab.com`, and `bitbucket.org`. Anyone can publish content there, and code in the sandbox can upload files there.

Because this agent installs packages while it runs, the developer keeps the setting `false` and lists only the registry hosts it needs in `allowed_hosts`. The exception is an environment whose `packages` setting (C#, Go: `Packages`) lists packages. That configuration requires `allow_package_managers` to be `true`.